Token bucket rate limiting on the Claude API replenishes an organization's capacity continuously, up to its maximum limit, with no reset at fixed intervals. A limit can also be reached over a shorter interval than its unit suggests. For instance, 60 requests per minute (RPM) might be enforced as 1 request per second, so a short burst can exceed the limit and trigger rate limit errors.